A new hire at a music-licensing marketplace inherits a half-finished task: connect a Google Cloud Storage bucket for Claude's Sealed Safety Data. The handover note gives a bucket name and no identifier. Sending the registration request returns an error, and she considers inventing a different bucket name to get past it.

The code in `error.details.error_code` is `storage_already_registered`, which means her organization has already registered that bucket for customer-owned storage, a feature of Enterprise Frontier Safeguards (beta). Anthropic's record of the bucket, called an External Storage, is already there, so a new name isn't needed. The Admin API can find the record:

```
GET /v1/organizations/external_storage
```

She looks for the External Storage whose `provider_config.bucket_name` matches the note, takes its `id` (a value like `estrg_01SDCCSbTxrXDpWc1phhtcfK`), and uses that `id` for the remaining setup steps.